The owner of a small print shop has connected his sales database to Claude and assumes it now covers everything: his inbox, his diary and how much money came in last month. The database is Zoho CRM.

It covers less than that. The CRM-of-record reference shared by skills in Anthropic's Small Business plugin says Zoho CRM holds contacts, leads, deals and activity. It goes on to say that Zoho CRM is **not** a substitute for three other things:

- a mail connector
- a calendar
- a revenue source

For the print shop, Zoho CRM can supply who his leads are, which deals are in the pipeline and what activity was logged. Deals carry an `Amount` field, but the reference still does not treat Zoho CRM as a revenue source, so his income question needs a different connection, as do his email and his schedule.